Lucía automates a newsletter's data table. Her request to Claude returns a correct dictionary, but a line like "Here is a JSON dictionary with names of famous athletes" comes first, and Python refuses to parse the whole reply.

Simple string parsing solves this, as shown in the Claude Cookbook recipe "Prompting Claude for JSON mode" (March 3, 2024, run on the legacy `claude-haiku-4-5`). Find the first opening brace and the last closing brace, slice between them, and parse:

```python
import json

def extract_json(response):
    json_start = response.index("{")
    json_end = response.rfind("}")
    return json.loads(response[json_start : json_end + 1])
```

Text before and after the object is discarded. This search stops doing the trick when a long, complicated prompt yields multiple JSON outputs. In that case Lucía should have Claude wrap each item in XML tags and extract those.